**My aunt's train is somewhere on its way and I want to know where. If I ask Claude through RailCore, is the position exact to the second?**

No. RailCore, the Indian Railways connector for Claude, can tell you where a train is right now, but its live positions can lag by a few minutes. Every answer says when it was last updated, so you can judge how fresh the position is. The same connector handles two related questions: which trains leave a given station in the next few hours, and which trains run between two places on a particular date.